**Q: I'm writing input validation for our provisioning script, and I want to reject bad role names before they hit the API. What role strings can a service account get when I add it to a workspace?**

Your validator needs four strings. On the Claude API's Create Service Account Workspace Member endpoint (`POST /v1/organizations/workspaces/{workspace_id}/service_accounts`), the `workspace_role` body parameter has the type `NoBillingWorkspaceRole`, and it takes one of these values:

- `"workspace_admin"`
- `"workspace_developer"`
- `"workspace_restricted_developer"`
- `"workspace_user"`

A request that makes the service account a restricted developer would carry this body:

```json
{
  "service_account_id": "svac_01SDCCSbTxrXDpWc1phhtcfK",
  "workspace_role": "workspace_restricted_developer"
}
```

Your script also needs an OAuth access token with the `org:admin` scope, since this endpoint does not accept Admin API keys.